**`/chat/legalhold/matters` and `/chat/legalhold/matters/{matterId}`**

`/chat/legalhold/matters` is the Zoom Team Chat API path for the collection of legal hold matters. A GET there lists the matters and a POST adds one. Appending `{matterId}` gives a second path, where PATCH updates a matter and DELETE deletes legal hold matters. The Zoom plugin's Team Chat reference assigns each call an operation ID, shown beside it here.

```
GET    /chat/legalhold/matters             listLegalHoldMatters
POST   /chat/legalhold/matters             addLegalHoldMatter
PATCH  /chat/legalhold/matters/{matterId}  updateLegalHoldMatter
DELETE /chat/legalhold/matters/{matterId}  deleteLegalHoldMatters
```